**Am I right that archiving a vault and deleting a vault are two different calls in the Claude API?**

Yes. The beta Vaults API in the Claude API lists them as separate operations, each with its own method and path. Deleting sends a DELETE request to the vault's own path, while archiving sends a POST request to an `/archive` path beneath it:

```
DELETE /v1/vaults/{vault_id}
POST /v1/vaults/{vault_id}/archive
```

In both cases `{vault_id}` identifies the vault being acted on. The `/archive` suffix matters, because a POST to `/v1/vaults/{vault_id}` without it is the operation that updates a vault.